Two tools make up the full tool list of a Claude marketplace connector devoted to web search and code docs search. One is named `get_code_context_exa` and the other is named `web_search_exa`. A reader who comes across either identifier is looking at a tool from Exa, the connector whose listing on claude.com shows this pair.